`claude_meetings_reply_limit_members` is an update type inside `ClaudeOrganizationSettingsUpdated` activities in the Claude Compliance API (`GET /v1/compliance/activities`). It records a change to the limit on how replies from members' connectors post in meetings with only members and trusted guests (people from outside the organization whom a member trusts). Both `current_value` and `previous_value` are optional and take `"members_choose"`, `"never_post"`, `"require_review"`, `"unspecified"` or null. A null `previous_value` means the setting had not been set for the organization, so members chose.

```json
{
  "type": "claude_meetings_reply_limit_members",
  "current_value": "require_review",
  "previous_value": null
}
```